# Design note: team-wide guardrails with Claude Code hooks

**Problem.** Our team has a few rules that must hold whenever Claude Code works in the repository, no matter which developer is running it. We need them guaranteed, not suggested.

**Mechanism.** We will use hooks, the commands that Claude Code runs at specific points in its lifecycle. Hooks are deterministic, meaning they always run, and that property is the reason for choosing them. The rules go on the `PreToolUse` event, which runs ahead of a tool call and is how hard rules get enforced.

**Rules to enforce.**

1. No writes to the production config directory.
2. No bash commands that contain `rm -rf`.
3. No commits to main.

**Distribution.** The hook definitions live in `.claude/settings.json`. Hooks placed there are project-level, and the file can be checked into the repo. Once it is committed, everyone on the team receives the same hooks automatically.

**Script location.** The checks themselves will be scripts kept in the project. Claude's current working directory is not something the commands should depend on, so each command refers to its script through the `CLAUDE_PROJECT_DIR` environment variable. An entry looks like this, with a script name of our own choosing:

```json
{
  "type": "command",
  "command": "\"$CLAUDE_PROJECT_DIR\"/scripts/check-rules.sh"
}
```

Written this way, the command finds the script wherever Claude happens to be working.